**Choosing an inference provider for self-hosted Claude Managed Agents: what each one receives**

The inference provider is the service that answers a self-hosted Claude Managed Agents server's model calls. The Claude API is the default, another provider can be configured, and the choice changes which identifiers leave your network.

**Claude API.** This is the only case in which the server connects directly to Anthropic. Each model call has up to three headers holding IDs that your server generated: `anthropic-managed-agents-session-id` for the session being served, `anthropic-managed-agents-agent-id` for its agent, and `anthropic-managed-agents-environment-id` for its environment. The request body also includes the field `metadata.user_id`.

**Microsoft Foundry.** The server's connection goes to Microsoft Foundry, while Anthropic continues to operate the model and process the calls. The three ID headers are never sent, as with every provider other than the Claude API. The `metadata.user_id` field is sent.

**Amazon Bedrock and Claude Models on Google Cloud (Google managed).** Calls to these carry neither the ID headers nor `metadata.user_id`.

**A model gateway.** The request format decides whether `metadata.user_id` is included. A gateway that accepts the same requests as the Claude API gets the field, and one that takes another format never does.

One item is common to all choices. Model calls and requests to list models always have a `User-Agent` header giving the server software's name and version. Anthropic can use it to count self-hosted Managed Agents usage wherever it arrives at Anthropic, for example on Claude API and Microsoft Foundry calls. That header does not single out your deployment, although on Claude API calls the server's credential does identify your organization.